A developer who has gathered Claude's replies to open-ended eval questions does not have to be the one who judges them. Writing the replies and their references, known as golden answers, to a CSV file lets another person take over. Comparing the replies with the golden answers oneself is the other route. Either choice completes the human grading step of "Building evals", a recipe published in the Claude Cookbook on March 3, 2024.